`/competitive-brief` is the slash command in Anthropic's product-management plugin (in the knowledge-work-plugins repository) that creates a competitive analysis brief. The plugin's README illustrates it with this example exchange:

```
You: /competitive-brief
Claude: Which competitor(s) or feature area do you want to analyze?
You: Compare our onboarding flow to [competitor A] and [competitor B]
Claude: [Researches competitor onboarding approaches]
Claude: [Generates brief with feature comparison, strengths/weaknesses, and strategic implications]
```

In the example, a scoping question comes first, research on the competitors' onboarding comes second, and the written brief comes last. That brief has three parts: a feature comparison, strengths and weaknesses, and strategic implications.